**Q: My script printed a session ID for Claude Managed Agents, and that's all I have. Is there a web page where I can inspect the run?**

Yes. Each session has a trace, and you get its URL by appending the session ID to `https://platform.claude.com/workspaces/default/agents/sessions/`. In the Java SDK, the ID comes from `session.id()` on the object that `client.beta().sessions().create(...)` returns:

```java
System.out.println("Trace: https://platform.claude.com/workspaces/default/agents/sessions/" + session.id());
```

Check the `default` segment before you rely on the link. It's correct only when your API key belongs to the Default workspace. With a key from any other workspace, put that workspace's ID where `default` appears and leave the rest of the URL unchanged.